**Q: If I run a new brand name and a new product through the claude-for-legal IP Counsel Plugin, are they cleared for launch without a lawyer?**

No. Both relevant commands produce early screens that go to an attorney.

```
/ip-legal:clearance [mark]
/ip-legal:fto-triage [product / claim scope]
```

The `clearance` command runs first-pass trademark clearance on the mark, made up of a knockout search plus confusion analysis, and an attorney still signs off. The `fto-triage` command runs freedom-to-operate triage, which looks at whether a product is blocked by someone else's patent. You give it the product or claim scope, and it surfaces blocking references for attorney review.